Promptfoo can connect to many different LLMs from different platforms, which it calls providers. The Retrieval Augmented Generation (RAG) cookbook in Anthropic's claude-cookbooks repository makes use of this in its end-to-end evaluation. The cookbook's tutorial notebook, `guide.ipynb`, used Claude Haiku with default sampling settings, and the end-to-end Promptfoo evaluation is where the cookbook experiments with different models.